A curriculum writer asks Claude to change the numbers and the character's name in a problem used across a set of leveled math sheets. From editing by hand, she knows the trap: the problem gets updated while a hint further down still refers to the old name.

Anthropic's k12-lesson-differentiation skill, published in the anthropics/k12-teacher-skills repository, names this trap. It calls stale prose "the most common consistency failure" in revisions. Editing `differentiation.json`, the common baseline for the teacher plan and three tier documents, is therefore only the first move. After those edits, Claude re-reads every document and fixes every sentence that still mentions the old context, names or numbers. The check covers all the documents in the set, including the teacher plan, and not only the one where the change was most visible.